**Q: Getting a 400 with `case_closed` when responding to a compliance case. Meaning?**

The compliance review case is already closed, and your request doesn't match what is recorded on it. The Claude API's beta Respond to Review Case endpoint (`POST /v1/compliance/review/cases/{case_id}/respond`) returns a 400 with `case_closed` in `error.details.error_code` in two situations: the closed case has a different response from the one you sent, or the closed case has no response at all. A closed case can't be reopened, so a new conclusion won't replace the outcome. An exact repeat of the recorded response, in any list order, returns 200 instead and changes nothing.